**Q: If both `OTEL_EXPORTER_OTLP_ENDPOINT` and `OTEL_EXPORTER_OTLP_METRICS_ENDPOINT` are set, which does Claude Code use?**

For metrics, Claude Code uses the per-signal one. A per-signal endpoint or protocol variable takes the place of the generic variable for its signal, and the other signals keep using the generic value.

```bash
export OTEL_EXPORTER_OTLP_PROTOCOL=grpc
export OTEL_EXPORTER_OTLP_ENDPOINT=http://localhost:4317
export OTEL_EXPORTER_OTLP_METRICS_PROTOCOL=http/protobuf
export OTEL_EXPORTER_OTLP_METRICS_ENDPOINT=http://localhost:4318/v1/metrics
```

Here metrics go to port 4318 and logs to port 4317. Machines with managed settings are the caveat: on v2.1.217 or later, a developer-set per-signal variable that conflicts with a managed one is removed at startup. A managed `OTEL_EXPORTER_OTLP_ENDPOINT`, for example, removes every developer-set per-signal endpoint.